A project manager at a law firm coordinates the work on several large matters and asks whether anyone has built AI help for the management side of legal work. Among the default watched registries of the Legal Builder Hub plugin, from Anthropic's claude-for-legal repository, one covers that field: lpm-skills.

A registry is a GitHub collection of community skills that the plugin can browse. The lpm-skills registry covers legal project management and comes from Scott Margetts / LegalOps Consulting. It lives at `github.com/legalopsconsulting/lpm-skills`.

It is one of three community registries pre-configured in the plugin's default allowlist, which the maintainers say they have reviewed. To search the watched registries and then install a skill he picks, the project manager runs:

```
/legal-builder-hub:registry-browser [query]
/legal-builder-hub:skill-installer [skill]
```